**Q: I'm new to this and our setup of Claude Desktop on third-party (3P) failed. Should I just email a screenshot of the error to get help?**

Generate a diagnostic report before you request support. It contains the configuration state, application logs, and environment details needed to investigate a failed installation or setup of Claude Desktop on 3P.

On the affected machine, go to **Help → Troubleshooting → Generate Diagnostic Report**, click **Export to file**, and save the `.zip` file. Open it and review the files inside, since log lines can quote text from files, messages, or tool output and can name files, folders, chats, and tasks. After that review, send the `.zip` file to your Anthropic representative.